**Q: I exported `ANTHROPIC_BASE_URL`, ran `ant --profile other-ws models list`, and the request didn't go to my host. Bug?**

That's the expected behavior in the latest version of the `ant` CLI. When you pass `--profile` and pipe no key or token to the command, API requests ignore `ANTHROPIC_BASE_URL`. The host is chosen in this order:

1. The value of `--base-url`, if you pass it.
2. The profile's `base_url` setting.
3. `https://api.anthropic.com`, if the profile has no `base_url`.

So add `--base-url` to the command, or store the host in the profile. `base_url` is a writable key for `ant profile set`. With the address in your own variable `MY_HOST`:

```bash
ant profile set base_url "$MY_HOST" --profile other-ws
```